/monday-brief is a skill in the Claude for Small Business plugin. It gives Claude instructions to read every business tool that has been connected and to write a single page that takes about a minute to scan. Each kind of tool supplies a different piece: accounting gives cash and receivables, the payment processor gives the sales trend, the CRM gives the pipeline, the calendar gives the week ahead, and email gives anything urgent.